**Finding the capabilities that matter for one job**

Priyanka has worked as an event planner for twelve years and is new to Claude. The feature roundups she has skimmed seem written for somebody else's profession, and she has been guessing which parts would apply to her days of vendors, schedules and seating plans.

Claude Academy has an item designed for newcomers in her position, called Explore what Claude can do for you. The method is simple: you tell Claude your role, and you get back a personalized guide to the capabilities that will matter for your work. Priyanka would state that she plans events and receive a guide shaped around that role.

Explore what Claude can do for you sits in the "Start here" part of the "Claude for personal use" collection, which is at https://academy.claude.com/collections/claude-for-you.